The Function Health listing on the Claude marketplace, at claude.com/marketplace/plugins/function, names three tools. The first is Health Summary, the second is Biomarkers, and the third is Health Action Plan / Meal Plan, which appears as a single entry despite the slash in its name. The listing serves Function members, who can securely view lab test results, ask health questions, and get nutrition plans.